Reopening a compacted session in Claude Code for VS Code, or working in one that has grown very long, are the two cases where a developer can now restore earlier messages. Anthropic added this during the week of December 14–18, 2026, and announced it in the changelog on Dec 19, 2026. The control that does it is labeled Show older messages.